Amara is writing her first Zoom integration for an Electron desktop app. She has pieces for logging in, listening for events and entering a call, but she is unsure in what sequence the app should run them.

The Zoom plugin's Meeting SDK Electron preflight runbook, in Anthropic's knowledge-work-plugins repository, asks developers to confirm this lifecycle order:

1. Initialize the SDK and register event handlers.
2. Authenticate the SDK session/token.
3. Join or start the meeting or webinar with role-appropriate credentials.
4. Handle in-meeting events and network/media state updates.

Reading her draft against the list, Amara notices that she registers handlers after joining, while the runbook places registration in the very first step, together with initialization. She moves it up, puts authentication second, and makes the join or start call third, passing the credentials that fit the user's role.